**Q: What do I actually type to get Claude to generate spec.md in the AI-native SDLC playbook?**

Open a Claude session with your organization's skills available (policies for brand, security, compliance and UX), and attach `intent.md`, the approved statement of what was asked for. The product owner's prompt should do three things: point at the intent, name the constraints and demand flagged concerns. Claude Academy's playbook gives this example:

```text
Read the attached intent.md and produce a requirements and design spec for integrating it into our existing codebase. Apply the skills available to you so the plan conforms to our brand guidelines, security policies and UX standards. Document the spec fully as spec.md, ready to hand to the engineering team. Describe clearly any areas of concern, especially where you cannot satisfy contradicting policies.
```